Letting the model find and run built-in slash commands was one of the changes in Claude Code 2.1.108. Commands like `/init`, `/review` and `/security-review` became discoverable and invocable by the model, and the route for this is the Skill tool. A second change in that release concerned naming: a user who types `/undo` gets `/rewind`, since the former was added as an alias of the latter.